Hana enabled a Claude Code plugin from her team and answered two prompts: an API endpoint and an API token. Later she opened her `settings.json` to check what she had entered. The endpoint was there, but the token was nowhere in the file, and she wondered whether it had been saved.

It was saved, in a different place. Those prompts come from the plugin's `userConfig`, the manifest section listing values Claude Code asks for. Ordinary values are written under `pluginConfigs` in the user's `settings.json`. Values whose field is marked sensitive go to Claude Code's credential store instead. The plugin author chose that behavior with one key:

```json
{
  "userConfig": {
    "api_token": {
      "type": "string",
      "title": "API token",
      "description": "API authentication token",
      "sensitive": true
    }
  }
}
```

The same flag also masks the input while she types it.